An application with several processing pipelines needs something that decides where each user input belongs. In a routing workflow built with the Claude API, input arrives first at a component that categorizes it with an initial call to Claude. The resulting category determines the single pipeline to which the input is passed on. The component that does this sorting is called the router.